**Q: We're about to rewrite the instructions on one of our Claude Tag Bundles. My teammate says every active session switches to the new text straight away. Is that so?**

No. Sessions that are already running keep the instructions they started with. Only sessions that start after the change use the new instructions.

A Bundle is what an organization attaches to Slack channels or workspaces in Claude Tag, and its `instructions` are changed with the beta Update Bundle endpoint, `POST /v1/organizations/claude_tag/bundles/{bundle_id}`. After that request, a session begun earlier still has the old text, while one begun later has the new text. To check the rewritten instructions, look at a session that started after the update.